"OG for Google Ads: Manage, Audit & Report" is a plugin that appears in the Claude marketplace, in the plugins area at claude.com/marketplace/plugins. Its job is to let a person manage their live Google Ads account using plain words. The listing, found at https://claude.com/marketplace/plugins/og-for-google-ads-manage-audit-report, opens with the line "Manage your live Google Ads account in plain words." and carries an "Add to Claude" link.